**Somebody archived the session while my tool was still working**

*Long job, result finally ready, and `sessions.events.send` gets refused. Should my Python client for Claude Managed Agents (beta) crash, or keep trying until it goes through?*

Log the refusal and let the event go. Sending to an archived session is the kind of refusal that a retry cannot change. Anthropic's reference custom tool loop (Python 3.11+, `anthropic` 2.19.0+) handles it inside `except APIError as error`:

```python
status = getattr(error, "status_code", None) or 500
if status in (401, 403):
    raise
if status < 500 and status not in (408, 409, 429):
    print(f"Send refused, so dropping it: {error}")
    return
```

Only 401 and 403 are fatal and get re-raised. Any other status below 500 drops the event, apart from 408, 409 and 429, which are retried every 10 seconds along with 5xx errors.